Some developers using Claude Managed Agents want an agent's tools to execute on a worker that they operate themselves, not in the sandboxed container that Anthropic would provision for each run. That choice is made through the environment config, the reusable description of the sandbox, and not through the agent's tools, skills, model or system prompt. The environment that moves tool execution onto the developer's worker is named `self_hosted`.